# Review comments on a Claude Code settings cleanup

A team proposes the following plan for machines running Claude Code 2.1.267, which sign in through a Claude apps gateway:

1. Pin the login method in managed settings.
2. Manually remove old API keys so they are not picked up.
3. Keep `keybindingFlavor`.
4. Set `maxEffortLevel` so everyone works at one fixed effort level.
5. Raise `bashOutputMaxChars` well past 128K characters.

```json
{
  "forceLoginMethod": "gateway"
}
```

**Items 1 and 2.** The pin already covers the concern. Version 2.1.261 (September 4, 2026) made machines with this managed setting ignore a leftover API key or claude.ai login and ask for `/login`. Bedrock, Vertex AI and Foundry sessions were left unaffected. If these machines also have `forceLoginGatewayUrl` in managed settings, 2.1.265 (September 8, 2026) made them gateway sessions from startup, again without using leftover credentials.

**Item 3.** Delete it. `keybindingFlavor` lost all effect in 2.1.261, when the prompt's word-editing keys were changed to match Bash.

**Item 4.** The setting does something different from what the plan assumes. Added in 2.1.267 (September 9, 2026), `maxEffortLevel` is a cap, and users can still choose a lower level. It works top-level or per model under `modelSettings`, and it holds on all providers, including Bedrock, Vertex and Foundry.

**Item 5.** The value is out of range. `bashOutputMaxChars` and its background-task counterpart `taskOutputMaxChars`, both from 2.1.261, raise how much output Claude gets inline before it is saved to a file, and they stop at 128K characters.